"We're approved, so it's live," writes a project manager at a moving company's quote estimator, closing the ticket about logging Anthropic staff views. The backend developer reopens it.

On Claude Platform, approval for Access Transparency and the feature being on are two different states. The approval alone doesn't turn on Access Transparency, which records human views of covered content as `anthropic_access` events in the Compliance API Activity Feed.

Where the approval comes from depends on the organization. Enterprise Frontier Safeguards and Enterprise Data Controls include it. Any other organization asks its Anthropic account representative. The approval is one of two things to have before attaching a customer-managed encryption key (CMEK), with the Compliance API turned on as the other, and attaching the key can then turn the feature on. The developer splits the ticket into "approved" and "enabled".